The RTMS quickstart in the partner-built Zoom plugin, part of Anthropic's knowledge-work-plugins repository, covers deploying a Zoom Realtime Media Streams (RTMS) app behind nginx with a path prefix such as `/my-app/`. It gives three rules for that setup. First, the Socket.IO path used by the client must match the nginx config. Second, API calls must use relative paths. Third, nginx must proxy the WebSocket location, which in the example is `/my-app/rtms-socket`.